**Which outbound destinations should self-hosted Claude Code containers reach?**

An operator running Claude Code cloud sessions on their own runners (self-hosted environments, in public beta for Team and Enterprise plans) should keep allowed outbound destinations to a short list. That list holds the hosts named in the runner's network requirements, the git host, and the particular internal services sessions need. Everything else stays blocked by the network segment or namespace in which the runner and session containers are deployed. This arrangement is called default-deny egress. Deployments that use a self-hosted Agent Proxy follow the runner egress rule instead of this list.